Recovering from a prefix-check 400 error inside a library, proxy or gateway doesn't repair the caller's conversation. The prefix check is the Claude API's test, on models with preserved thinking, that the system prompt, tools and earlier messages ahead of a thinking block are unchanged. Middleware may get a failed request through, but the caller's history still holds the change that caused the failure. The middleware should say that it recovered.